**Q: Our requirements file lists both `anthropic[aiohttp]` and `httpx_aiohttp`. A teammate says the second one has to stay for v1 of the Anthropic Python SDK. True?**

Your teammate's information is out of date. When you migrate the Anthropic Python SDK from `0.x` to v1, drop `httpx_aiohttp` from your requirements, since `anthropic[aiohttp]` is enough by itself.

```text
# Before (0.x)
anthropic[aiohttp]
httpx_aiohttp

# After (v1)
anthropic[aiohttp]
```

Version 1 also moved its HTTP layer from `httpx` to the `httpx2` fork. The SDK's own re-export `anthropic.DefaultAioHttpClient` already points at `httpx2`, so code that uses it keeps working unchanged.